**Building a "Disconnect Claude account" button in Python**

An app that uses Sign in with Claude (beta; endpoints and parameters can change) may want a settings button that ends the user's sign-in connection, the lasting link created when the user approved offline access. The backend sends a POST to `https://auth.claude.com/v1/oauth/revoke` with the refresh token as `token`, the client ID, and client authentication. This version authenticates with a client assertion and uses `httpx`.

```python
import httpx

def disconnect(refresh_token, client_id, assertion):
    response = httpx.post(
        "https://auth.claude.com/v1/oauth/revoke",
        json={
            "token": refresh_token,
            "client_id": client_id,
            "client_assertion_type": "urn:ietf:params:oauth:client-assertion-type:jwt-bearer",
            "client_assertion": assertion,
        },
        timeout=10,
    )
    if not response.is_success:
        try:
            error = response.json().get("error")
        except ValueError:
            error = None
        code = error if isinstance(error, str) else ""
        raise RuntimeError(f"Revoke failed: {response.status_code} {code}")
    return response.json()["revoked_connection_ids"]
```

**Pass the newest refresh token.** When a user signs in again with offline access, the connection keeps its ID and takes on the new scopes, but the earlier tokens end. Only the latest refresh token is worth storing, and it is the one to send here. A repeat sign-in without offline access changes neither the connection nor its tokens.

**Keep failures short.** The exception carries the status code and the `error` code only, so the response body stays out of logs.

**Check the list before showing "Disconnected".** A result such as `["ocon_01HV9Z"]` names the connection that ended. An empty list means this request unlinked nothing: the connection might have ended earlier, or the token might not meet the sign-in revocation rules. If the link might still be active, unlink it in the Claude Console or direct the user to unlink on claude.ai.

**Warn before the click.** Unlinking is irreversible. Linking again takes a new sign-in with offline access approved, and that creates a new connection.